A release manager notices that a pull request passed CI with a green job even though the automated policy review had flagged one of the plugins it added. She wants such a result to stop the job.

That green result is the default behavior of `scan-plugins`, the Claude-based review action in anthropics/claude-plugins-community. Its `fail-on-findings` input defaults to `false`, so findings appear only as `::warning` annotations and a step-summary table. To hard-block, she sets it in the step:

```yaml
        with:
          anthropic-api-key: ${{ secrets.ANTHROPIC_API_KEY }}
          fail-on-findings: "true"
```

Two cases now fail the job. One is a verdict of `passes:false`. The other is an entry listed as "not assessed", meaning it could not be reviewed at all, for example after a clone failure, a timeout, or because it was too large. Such an entry fails the step instead of passing unreviewed, and findings are emitted as `::error` annotations.